**An upgrade step that forces a model decision**

Most edits on the way from 0.x to 1.x of the `anthropic` Python SDK are mechanical, but one kind of legacy Claude API code requires both a rewrite and a judgment call. It must move to the Messages API, and someone must choose the model that the new requests will use. To find the affected code, search for `completions.create`, `HUMAN_PROMPT` and `AI_PROMPT`, since all three break on 1.x.

```bash
grep -rnE "completions\.create|HUMAN_PROMPT|AI_PROMPT" src/
```